Cutting off a leaked token, or replacing it, works on live sessions in Claude Managed Agents (beta). You delete, archive or rotate the credential in its vault, the end user's credential collection, and running sessions pick up the change without being restarted. An expired access token on an `mcp_oauth` credential gets refreshed by the same process. Behind both behaviors is periodic credential re-resolution, which happens during a session as well as during the vault lifecycle.